Editing `values.yaml` to send a live Claude Enterprise MCP tunnel stack through your network's forward proxy calls for one precaution when the Helm release is deployed through Argo CD. The result has to be verified before automatic syncing resumes. So on a stack that is already running, turn off Argo CD's automated sync, make the forward proxy change, and keep the setting off until your check is done.